**Taking a service account out of a workspace**

An organization administrator who wants a service account to stop being a member of a workspace sends an HTTP DELETE request that names both IDs. The path is `/v1/organizations/workspaces/{workspace_id}/service_accounts/{service_account_id}` on `api.anthropic.com`, and the request needs an `org:admin`-scoped OAuth access token rather than an Admin API key. In the Claude API, this operation is called Delete Service Account Workspace Member. It cannot end an implicit default-workspace membership.